Once financial figures have been extracted from deal documents, they still have to be made consistent, laid out in a spreadsheet and, where forecasts exist, arranged into scenarios. Those three jobs are Phase 2 (Data Normalization and Standardization), Phase 3 (Build Excel Workbook) and Phase 4 (Scenario Building, only if projections are included). They come after the Phase 1 extraction work in datapack-builder, a skill in the investment-banking plugin of the anthropics/financial-services repository.